Every request from a board-game rules helper fails with a 400 since a teammate upgraded the main model. The helper, a Go service, also names a second model for the main one to consult, and that setting was left untouched.

The second model is declared through the advisor tool, a beta feature of the Claude API, and the tool constrains the pairing. The executor is the request's top-level model. The advisor model must be >= the executor, and an invalid pair returns 400. After changing either one, compare the two `Model` values. This pairing is valid:

```go
Model: "claude-sonnet-5-6", // executor
Tools: []anthropic.BetaToolUnionParam{
    {OfAdvisorTool20260301: &anthropic.BetaAdvisorTool20260301Param{
        Model: "claude-opus-5-6", // advisor
    }},
},
Betas: []anthropic.AnthropicBeta{anthropic.AnthropicBetaAdvisorTool2026_03_01},
```

These fields belong to `anthropic.BetaMessageNewParams`, sent with `client.Beta.Messages.New`.